`version` in an Agent Skill entry of `container["skills"]` points to the newest release in two cases on the Claude Messages API: when its value is `"latest"`, and when the field is absent. These two Python entries therefore behave alike:

```python
{"type": "custom", "skill_id": "skill_01AbCdEfGhIjKlMnOpQrStUv", "version": "latest"}
{"type": "custom", "skill_id": "skill_01AbCdEfGhIjKlMnOpQrStUv"}
```

That suits development, where each iteration is picked up automatically. It is a risk in production, since an upload by anyone in the workspace immediately changes what your production agents run. Pin a specific version there.